The IP Allowlist API is a part of Anthropic's Admin API for managing an organization's IP allowlist, meaning its list of allowed IP addresses. Anthropic announced on Dec 9, 2026, in the claude.com changelog, that the IP Allowlist API was available in beta. The announcement named two kinds of organization that could manage their IP allowlist with the Admin API from that point: Claude Enterprise organizations and Claude Console organizations.